**Q: Simplest setup for my Claude API eval would be to have the model I'm testing also grade its answers. One model, one config. Any downside?**

The downside is self-preference. A judge model from the same family as a model under test tends to prefer outputs that resemble its own, which tilts the scores.

Two levels of precaution follow from that. At minimum, avoid using the exact model under test as its own judge, which rules out the setup you describe. For close calls, consider going further: use a judge from a different model family, or a small jury of several judges. The first is something to avoid in general, while the second is an option to weigh when the variants score near each other.